In spring 2024, a professor contacted Anthropic about free API credits for a study of model oversight. The project was shelved, and now it is restarting with new students and a sharper research question. He is tempted to dig up the old message and follow up on it.

A fresh application is the route Anthropic offers. Its External Researcher Access Program, which provides free API credits for high-priority AI safety and alignment research, was substantially revised in July 2024. Researchers who got in touch before that date may apply again, as may anyone whose initial application was a significant time ago.

He should complete the new application form at https://forms.gle/pZYC8f6qYqSKvRWn9, giving details of his team and research topic along with whatever has changed. Submissions are evaluated on the first Monday of each month. Approved applicants are notified promptly, and no reply means the application was not approved.